# Retrospective: the advisor that was never called

**What we built.** Our bug-fixing agent used Claude Sonnet 5.5 as executor at its default effort, `high`, with Claude Opus 5.5 available through the advisor tool, which lets the executor consult a second model.

**What we saw.** The pilot logs contained no consults. Adding the coding system prompt suggested in the advisor tool documentation did not produce any.

**Why the plan was wrong.** We had assumed that results for an older pairing would carry over. Anthropic's pairings of a Claude Sonnet 5 executor and a Claude Opus 5 advisor on its SWE-bench Pro subset ran at default effort on August 7 and 8, 2026 (a run plus an exact replication), and at low effort once on August 8. Their shared baseline was Claude Sonnet 5 alone at default effort, 77.4% over two runs ten days later. None of that involved Sonnet 5.5.

**The measurement we missed.** Anthropic checked our exact model pair on September 24, 2026, with one attempt on each of 20 problems:

| Claude Sonnet 5.5 effort | Consults, no suggested prompt | Consults, with prompt |
| --- | --- | --- |
| `high` | 0 of 20 | 0 of 20 |
| `xhigh` | 3 of 20 | 4 of 20 |

The consults occurred on the attempts with the most turns.

**Next trial.** Our test suite identifies failed fixes, so we will try escalation on Claude Opus 5.5 alone. In Anthropic's task-by-task analysis, starting at `low` and retrying failures at `high` solved 96.4% to 97.5% across run pairings for about $0.17 USD, the cheapest of four policies. Starting at `medium` gave 96.0% to 97.1% for about $0.24 USD. A single `high` pass gave 94.8% to 95.8% for $0.29 USD, and retrying `high` on its failures gave 96.9% for $0.31 USD.